A developer on a recipe-planning app has been borrowing a teammate's API key for weeks, assuming that only an admin can issue new ones. She was already added to the team's "Recipes" workspace on Claude Platform, where a workspace is a division of an organization that separates projects, environments or teams.

Her workspace role may let her make her own key. Members who hold the Workspace Limited Developer, Workspace Developer or Workspace Admin role can create two key types in their workspace: personal keys and legacy workspace keys. If she holds any of those three roles in "Recipes", she can stop borrowing and create one of those keys there.

The Claude Code workspace is an exception. Claude Code mints a per-user API key in it at sign-in, and keys cannot be created there manually from the Claude Console.